**I'm scripting this in bash and I'm not sure how authentication works. What does a curl command to archive a Managed Agents thread on Amazon Bedrock look like?**

The request goes to the regional Bedrock host and is signed with AWS SigV4 using your AWS credentials. For the beta Archive Session Thread endpoint, the call is:

```bash
curl https://bedrock.$AWS_REGION.amazonaws.com/anthropic/v1/sessions/$SESSION_ID/threads/$THREAD_ID/archive \
    -X POST \
    -H 'anthropic-version: 2026-10-21' \
    -H 'anthropic-beta: managed-agents-2026-04-01' \
    --aws-sigv4 "aws:amz:$AWS_REGION:bedrock" \
    --user "$AWS_ACCESS_KEY_ID:$AWS_SECRET_ACCESS_KEY" \
    -H "x-amz-security-token: $AWS_SESSION_TOKEN"
```

The `--aws-sigv4` option names the region and the `bedrock` service, `--user` supplies the access key ID and secret key, and `x-amz-security-token` carries the session token. Set `SESSION_ID` and `THREAD_ID` to the session and the thread you want archived.